**Not every tool follows the same loop**

A market researcher's script already handles a home-built currency converter: Claude asks for a conversion, the script computes it and sends back the number. She now wants the web searches in her batch job handled too, and starts copying the same handler.

The Claude API distinguishes two types of tools. Client tools are the ones she runs herself: the model returns a `tool_use` block, her code executes the tool with the generated input, and she may reply with a `tool_result` block. Her converter is one of these. Server tools are the second type, and the web search tool is an example. The run-it-yourself flow is described for client tools only, while each server tool has its own behavior and its own documentation. Before adding web search to a Message Batch request's `tools`, she should read how that tool works.